Four of five values have found their place. The developer of a theater's stage-management tool has set the Slack token URL, app ID, scopes and refresh token, and is left holding the app's client secret with no idea which setter takes it.

When a Java program stores an MCP OAuth credential in a Claude Managed Agents vault, the container that holds MCP server credentials for sessions, the secret goes into the refresh settings. The Anthropic Java SDK's builder method is `clientSecretPostTokenEndpointAuth("...")` on `BetaManagedAgentsMcpOAuthRefreshParams`, alongside `clientId` and `tokenEndpoint`:

```java
BetaManagedAgentsMcpOAuthRefreshParams.builder()
    .tokenEndpoint("https://slack.com/api/oauth.v2.access")
    .clientId("1234567890.0987654321")
    .scope("channels:read chat:write")
    .refreshToken("xoxe-1-...")
    .clientSecretPostTokenEndpointAuth("abc123...")
    .build();
```

The method takes the secret as a string. This class is part of the SDK's beta models, and the built object is handed to `.refresh(...)` on `BetaManagedAgentsMcpOAuthCreateParams.builder()` when the credential is created.